At a veterinary clinic, Claude converts voicemail transcripts into appointment records with a required structure, and a tool then writes each record to the calendar. The developer has added a repair step: if a record looks malformed, the code salvages whichever fields it can and books the slot anyway.

The Claude API reports this failure directly. Each response has a `stop_reason` field giving the reason generation ended, and the value `"schema_enforcement_failed"` means that the output never matched the supplied schema. Two rules apply to such a response: discard the output, and run no tools from it. The salvage step breaks both rules, so the Python handler should exit before anything reaches the calendar:

```python
if response.stop_reason == "schema_enforcement_failed":
    return None  # discard the output, run no tools
```